**A Claude Code reviewer without Edit is not read-only**

Leaving Edit and Write out of a Claude Code subagent's tools does not prevent file changes when Bash remains available. Anthropic's example for reviewing recent changes illustrates this, with these frontmatter lines:

```yaml
tools: Read, Grep, Glob, Bash
model: inherit
```

It starts by running git diff, then reports what it finds in three groups: critical issues, warnings, and suggestions. Because of its Bash access, it is able to modify files as well. The example is named `code-reviewer`.